**Q: I use Claude Code in VS Code on a GitLab project that has hooks. My branch is already pushed, yet `/ship` reviews and commits nothing, and `/steward` won't work either. What's going on?**

A project hook on shell commands can cause both. In VS Code or the Desktop app, on GitLab, Bitbucket, or Azure DevOps, such a hook can make `/ship` go to the review and commit nothing when your branch is already on the remote. No `/ship didn't commit or push` message appears in this case. Push the branch yourself.

The same hook blocks `/steward`, the command that starts Claude's ongoing work on an already open request, and it stays blocked until you change the hook.